**`agent_id` and `agent_version` on List Sessions**

`agent_id` is an optional string query parameter on `GET /v1/sessions`, the Claude API's List Sessions endpoint in the Managed Agents beta. It limits results to sessions created with that agent ID. Its companion, `agent_version`, is an optional int32 number that filters by agent version, but it only applies when `agent_id` is also set.

```bash
curl "https://api.anthropic.com/v1/sessions?agent_id=agent_011CZkYpogX7uDKUyvBTophP&agent_version=1" \
    -H 'anthropic-version: 2026-10-21' \
    -H 'anthropic-beta: managed-agents-2026-04-01' \
    -H "Authorization: Bearer $ANTHROPIC_API_KEY"
```